**Q: My backend is written in Python and I'd like to add Claude to it. Is there a library from Anthropic for that?**

Yes, the Anthropic SDK for Python is made for this. It gives Python applications access to the Claude API, so your backend can send messages to a Claude model and read the replies from Python code. The package is named `anthropic` on PyPI and needs Python 3.10 or later. After installing it with `pip install anthropic`, you create a client object and call `client.messages.create()`:

```python
from anthropic import Anthropic

client = Anthropic()  # uses the ANTHROPIC_API_KEY environment variable

message = client.messages.create(
    max_tokens=1024,
    messages=[{"role": "user", "content": "Hello, Claude"}],
    model="claude-opus-5-6",
)
print(message.content)
```

Full documentation for the SDK is at platform.claude.com/docs/en/api/sdks/python.